**Progress updates and reasoning are both hidden by default on Claude Opus 5.6**

A progress update is any text between tool calls that runs longer than a sentence or two. Claude Opus 5.6 hides these updates by default, along with its reasoning, because its `thinking` blocks come back empty in Messages API responses. Shorter text between tool calls isn't affected and remains in `text` blocks. The `display` field of `thinking` is the setting for requesting summaries.